**Q: I join scan-run events to our records on `scan_id`, treating it as the run's first scan. Some archive events don't match. Isn't it always the index-0 scan?**

No, and that explains the mismatches. In the `claude_code_security_scan_run_updated` activity from the Compliance API (`GET /v1/compliance/activities`), `scan_id` is the tagged ID of whichever scan the request named. For archiving and unarchiving a Claude Code Security scan run, that can be any scan in the run. It is not necessarily the canonical scan, the one with `run_index=0`. When the run is resumed after a billing pause, `scan_id` identifies the paused scan.

To fix the join, match the event's `scan_id` against all the scans you have recorded for a run instead of only its canonical one.